An office manager at a small architecture firm finished connecting Claude to the firm's Slack workspace, announced it to everyone, and tagged Claude in a project channel. No answer came. The firm is on a Claude Team plan, and nobody has put money into its usage balance.

That empty balance is enough to explain the symptom. Claude Tag, which is Claude working in a team's Slack channels, has a funding prerequisite on the Team plan: it won't answer in channels until the organization's usage balance is funded. The remedy is to fund the usage balance of the Claude organization that holds the Slack pairing and then tag Claude again. A Team plan customer should treat funding as part of setup and complete it before inviting colleagues to try Claude Tag.